`agenttoolset` (`github.com/anthropics/anthropic-sdk-go/v2/tools/agenttoolset`) is the Anthropic Go SDK package with the standard `agent_toolset_20260401` tools for self-hosted managed-agents sessions: `bash`, `read`, `write`, `edit`, `glob` and `grep`. It also contains the workdir/skills `AgentToolContext` and the skill-download helper. The tools come back as a plain `[]anthropic.BetaTool`, ready to filter or extend:

```go
tools := agenttoolset.BetaAgentToolset20260401(env)
```

The file tools confine themselves to the workdir, are symlink-aware and are safe without a sandbox. `bash` is unrestricted and should run inside one.